**Flags accepted by `claude agents` in Claude Code 2.1.143**

`claude agents` accepted two groups of flags in Claude Code 2.1.143 (May 15, 2026). The first group, `--add-dir`, `--settings`, `--mcp-config` and `--plugin-dir`, was applied both to the dashboard and to background sessions dispatched from it. The second group, `--permission-mode`, `--model`, `--effort` and `--dangerously-skip-permissions`, set the defaults for sessions dispatched from the view.